**Drafting a research memo when plugins are admin-controlled**

Some Claude Cowork users cannot add plugins themselves, since an admin decides which ones are available. They can still produce a legal research memo: the prompt asking Claude to research a question and draft a cited memo runs fine with no plugin installed. For those who do have access, the recommended first step is adding the plugin named Litigation Legal.